Select is one of three tiers used on the Claude Service partners page at claude.com/marketplace/service-partners, next to Global Premier and Preferred. The firms displayed under "Select partners" include 10Clouds Financial Institutions, 10K Advisors, 28Stone Consulting, 3Pillar Global, A.Team and Accedia. Like the other partners, they are listed as certified experts for rolling Claude out across an organization.